A graduate student in urban planning wants a list of bike-share programs in mid-sized European cities, with fleet sizes and launch years. She knows the information is scattered over city portals and operator pages, but she has no idea which addresses to visit.

The Firecrawl plugin for Claude Code includes an AI agent built for autonomous multi-source data gathering. She starts it with this command:

```
/firecrawl:agent
```

Then she describes the data she needs in plain language, such as the programs, fleet sizes and years. According to the plugin's marketplace listing, the agent finds, navigates and extracts that data across multiple websites, and no URLs are required. That suits her case, because her problem was finding the sources, and a single-page command like `/firecrawl:scrape` works on one webpage at a time.